**Q: My company set up Claude for PowerPoint through Amazon Bedrock. I assumed it had every feature, but I can't find dictation or icon search. Is my install faulty?**

Your install is probably fine. When the Claude for M365 add-ins run through third-party platforms (Amazon Bedrock, Google Cloud Vertex AI, Microsoft Foundry or an LLM gateway), three features aren't available: dictation, working across apps, and icon search in PowerPoint. Connectors are restricted too: you get only the MCP servers that your admin configures.

If you need any of these, ask your admin about signing in with a Claude account instead. Web search and code execution are a separate case, because they depend on where your gateway or cloud provider sends requests.